JSON field order and a changed output limit are two things that can lead to another prompt cache write during a resumed turn, on one platform in particular. The output limit is `max_tokens`, written `MaxTokens` in the Go and C# SDKs, `.maxTokens()` in Java and `maxTokens` in PHP. The platform is Claude Models on Google Cloud (Google managed), and this is a platform difference in how usage is counted for the beta Resumable Messages feature.